What the Anthropic SDK needs as its identity token, when an Azure Kubernetes Service (AKS) pod reaches the Claude API through Entra Workload Identity, is an access token issued by Microsoft Entra. The pod does not start with one. Kubernetes gives it a service account token bearing the signature of the AKS cluster's OIDC issuer. A first hop therefore trades that token at `https://login.microsoftonline.com/<TENANT_ID>/oauth2/v2.0/token` under a federated `client_credentials` grant, and only the result goes to the SDK. The starting token is the file whose path is in `AZURE_FEDERATED_TOKEN_FILE`.